A freeze in the Model Context Protocol (MCP) release cycle restricts what can be merged before a specification release; soft freeze falls 2.5 months before release and hard freeze 1 month before. It applies to everything that is not yet merged when it starts. A SEP (an MCP proposal) that was already accepted, or whose vote was still open at that point, follows the freeze like any other change. Changes meant for future releases remain in proposal branches or pull requests until the current release is published.